**Q: What figures belong in each row when I compare Claude API configurations for speed?**

Four figures describe each configuration: the wait in seconds, the quality from your eval, the cost per task, and the number of runs behind those numbers. If someone set a target for the work, also state whether that configuration meets it. This applies to both results you lead with after measuring a paid lever, namely the best at no more than today's cost and the best within the cost limit. With those figures in place, recommend one configuration and say what would change the recommendation, then leave the decision to the person who owns the workload.